In a Git repository, a robotics manufacturer keeps a file listing what Claude should load in each engineering Slack channel. One developer is writing a pre-merge check so that bad entries get caught in review, and so far it only tests that each ID starts with `plugin_`.

The file feeds a Claude Tag Bundle, which gives Claude tools in the Slack channels and workspaces it's attached to. It is applied through the Claude Tag API, a beta for Claude Enterprise organizations only. A well-formed ID isn't sufficient, because additions are subject to the Claude Tag Bundle rules and limits. These cover which plugins can be added, entry rules, and limits, and the API refuses a plugin that doesn't meet the conditions for adding plugins.

The check should be based on those rules and should flag deletions too. The API can't add some removed plugins back, such as one limited to a group of members.